A locally modified file from a `read_only` memory store persists in its modified state on a self-hosted Claude Managed Agents worker (beta). Later tool calls see the changed content for as long as that worker serves the session, since the worker does not put the original back by itself. One event replaces it: when the hosted store gains a new version of that file during the session, the worker's next sync overwrites the local file with it.